**We run a fairly large team. How does Anthropic suggest organizing Skills so everyone can use them?**

Whatever the team size, Anthropic's November 19, 2025 article on creating Skills suggests a shared document repository holding skill specifications. Smaller teams can use a template with name, description, instructions and version info. Medium to large teams are advised to establish a governance process. That means designating skill owners for each domain, such as finance, legal and marketing, and keeping a central wiki or shared drive as the skill library. Each skill should come with usage examples and common troubleshooting, skills should be versioned with changes recorded in a changelog, and quarterly reviews should update or retire outdated ones.